Helga manages the budget for a community theater and is preparing a board meeting. She needs a new tab for the spring season, a column for ticket revenue, highlighted cells where spending runs over, and an extra slide in the deck. She asks whether Claude can make such edits inside her team's workspace.

The Ambiguous plugin in the Claude marketplace lists tools, the named actions the plugin offers Claude, that cover this kind of work. For spreadsheets it lists `add_sheet_tab`, `add_sheet_column`, `add_sheet_rows` and `add_conditional_format`. For presentations there is `add_slide`. Tasks are served by `add_task_attachment` and `add_task_comment_reaction`. Going by their names, Helga's new tab matches `add_sheet_tab`, the revenue column `add_sheet_column`, the highlighting `add_conditional_format`, and the extra slide `add_slide`. Ambiguous is a workspace of 17 apps built for human-AI collaboration.